A user who wants to know which objections and trends are appearing in their team's sales calls can ask Claude in natural language. The same goes for querying the team's call transcripts, reviewing scorecards, analyzing the health of a deal, or making a snippet that can be shared. What makes these requests possible is Attention, a connector for sales conversations that is listed in the Claude marketplace.